Elena, a freelance developer, knows what improvement she wants to make to an @claude plugin but has never submitted anything to Anthropic's repositories. She asks which branch to start from and what the maintainers expect to receive.

The anthropics/claude-tag-plugins repository, which holds plugins connecting @claude to SaaS services, defines its pull request process in four steps:

1. Fork the repo and create a branch from `main`.
2. Make the changes following the contributing guidelines.
3. Open a pull request against `main` with a clear description of what changed and why.
4. Sign the CLA, Anthropic's Contributor License Agreement, when the bot prompts for it.

The fourth step is for first-time contributors only, so it applies to Elena's first pull request. Her description needs to state both the change and the reason for it.